**Q: Is a new Claude Enterprise plugin version that's held for its scan guaranteed to go live eventually? I want my deploy job to block until it does.**

There is no such guarantee, so do not block on `served_version_id` catching up with `latest_version_id`. A waiting version (stored, but not served pending its content scan) might never be served. The scan could fail, for example, or an upload could cancel the wait, and a job polling the Plugins API for matching pointers could run forever. While scanning is on, the version is served only when its own `content_scan` reads `completed` with `pass` or `warn`:

```json
"content_scan": { "status": "completed", "assessment": "pass", "reason": null }
```

From that point it is normally served without anyone having to choose it.